**Cloud Run 403 before the request reaches the gateway**

*Claude apps gateway on Cloud Run. `403 Forbidden`, and the request never gets to the container. Why?*

Cloud Run's invoker IAM check is still enabled. That check has to allow unauthenticated requests, since Claude apps gateway runs its own OIDC sign-in and its clients don't send a GCP token. Add one of two flags to `gcloud run deploy`:

- `--no-invoker-iam-check` disables the check, with no `allUsers` binding to manage.
- `--allow-unauthenticated` grants `allUsers` the `run.invoker` role. Use it if your organization doesn't allow the first flag.

With either one, keep `--ingress` set so the service stays limited to your corporate network; the example deployment uses `--ingress=internal`. Once a request reaches the container, the gateway's OIDC sign-in authenticates it, and `allowed_email_domains` controls which domains may sign in.